**Can I send a failing test or a merge conflict to Claude from VS Code without copying and pasting the error?**

With Claude Code 2.1.331, the VS Code extension has commands for both. "Fix with Claude Code" appears as a quick fix for errors and warnings, and it is also offered on failed tests in the test peek and the Test Results view. Choosing it puts the problem into the chat box.

For conflicts, the release added "Resolve Merge Conflicts". You will find it in the editor title of a file that has merge conflicts and on the Merge Changes group in Source Control.